**I was about to file attestation updates from the Claude Compliance API as some kind of OCSF finding. Is that the intended category?**

It isn't. The Security posture activity `org_security_control_attestation_updated` belongs in the Entity Management class of the Open Cybersecurity Schema Framework (OCSF) 1.6.0. Events in that class report an operation on a managed entity, and here the entity is the organization's attestation for a security control. Four values are constant: `class_uid` is `3004`, `category_uid` is `3` (Identity & Access Management), `entity.type_id` is `99` (Other), and `entity.type` is `Security control attestation`.

```json
{
  "class_uid": 3004,
  "category_uid": 3,
  "entity": {
    "type_id": 99,
    "type": "Security control attestation"
  }
}
```